One type name on the left of the assignment and another on the right: that is how a Claude API client declaration looks in the Anthropic Java SDK.

```java
AnthropicClient client = AnthropicOkHttpClient.builder()
    .apiKey("my-anthropic-api-key")
    .build();
```

Both names need an import, and their packages differ. The declared type of the variable is `com.anthropic.client.AnthropicClient`. The class that does the creating is `com.anthropic.client.okhttp.AnthropicOkHttpClient`, which a project gets by depending on the `anthropic-java` artifact.